**Review notes on a pull request to Anthropic's Python SDK**

The comments below are illustrative. Each applies a rule from CLAUDE.md, the contributor guide in the anthropics/anthropic-sdk-python repository.

**On an argument annotated `Any`.** `Any`, `object` and `cast(Any, ...)` are avoided unless absolutely necessary. A Protocol can describe the shape that this argument accepts.

**On a new TypeVar.** It needs a `bound=`. Only a TypeVar intended to be fully generic, like `_T`, goes without one.

**On a pyright pragma at the top of the file.** File-wide pragmas aren't added. A suppression names its rule, as in `# pyright: ignore[reportX]`, and its reason should be obvious.

**On a call to `inspect.signature`.** Typing the input and branching on the type is the first choice. Backwards compatibility sometimes requires reading a signature, as with a callback written before a parameter existed, which is what `accepts_force_refresh` in `lib/credentials/_cache.py` handles. In that case the function to call is `signature_without_evaluating_annotations` from `_utils`.

**On passing the subclass into `super().__init__()`.** This was done to discover which members the subclass overrode. The guide's alternative is to mark the base implementations with a small decorator or a private attribute and filter on that mark.

**On a parameter that one path ignores.** Callers will assume it works, so it shouldn't be exposed on that path.

**On a defensive copy.** Which mutation does it prevent? If one can be named, the copy stays and a test pins the behavior. Otherwise the copy is removed.